A developer new to Claude and an experienced builder can attend the same Anthropic event, since Anthropic says its sessions are tailored to both levels. The intended audience consists of three groups who are building with AI: technical leaders, engineers, and software developers. The event series aimed at them is Code with Claude.